Image count and file size limits for Claude's vision feature, as given in the Claude Academy course on Claude with Google Cloud's Vertex AI, come in two parts. A single request may hold up to 100 images, counted across all of the messages in that request. Each image may be at most 10MB. That size is measured after base64 encoding, the text form in which the image is sent.